**The cheaper model is in place: is tuning finished?**

Not yet. A team that has just shifted its Claude API workload to a lower model tier still has a setting that was chosen on the previous model. Because the model change has already traded away some capability, and lowering that setting trades away more, it has to be tested afresh in single-notch steps against the eval. The setting is `effort`, and the follow-up to a tier drop is to sweep it again.